A freelance translator has hooked her Mac's text messages up to her Claude Code assistant. She sends a message from her phone and nothing reaches the assistant, and she isn't sure who else could get through.

The iMessage plugin (`imessage@claude-plugins-official`, in Anthropic's claude-plugins-official GitHub repository) includes a skill for this situation. Inside a Claude Code session she runs:

```
/imessage:configure
```

The skill checks the iMessage channel setup and reviews the access policy, meaning the rules for which senders reach the assistant. Its description lists when it applies: a user asks to configure iMessage, asks "how do I set this up" or "who can reach me," or wants to know why texts aren't reaching the assistant. Her two questions both fall on that list.